A solo practitioner tracks her clients' marks in a spreadsheet with a few blank cells, and she has no docketing software to plug in. She wants to start using the `/ip-legal:portfolio` skill from the IP Counsel plugin in Anthropic's claude-for-legal repository. Its initialise mode, which builds the `portfolio.yaml` register, has a path for her.

With no IP management system connected, the skill tells Claude to ask her to share the spreadsheet or export and to import what is present. Any asset missing a registration or grant date is flagged as `unknown` for deadline computation, since deadlines are calculated from those dates. Her blank cells show up as gaps to fill.

If she had nothing at hand, not even a spreadsheet, Claude would walk through the assets interactively, covering type, jurisdiction, number, key dates and owner.